**Q: Hi! I'm adding in-meeting chat to a Windows Zoom app. Does the Zoom plugin's Windows skill go beyond plain text messages?**

It does. The zoom-meeting-sdk-windows skill, part of the partner-built Zoom plugin in Anthropic's knowledge-work-plugins repository, has a Chat guide at `examples/chat.md` on sending and receiving messages with the Zoom Windows Meeting SDK.

Beyond basic sending and receiving, the guide covers rich text formatting, namely bold, italic and links. It also covers private messages, threading and file transfer events. This Chat guide is the single document the skill lists for developers who want to implement chat.